Snowflakes are Discord's permanent numeric IDs, such as `184695080709324800`, and they are what the Claude Code Discord plugin stores in its allowlist. A username can change, but a snowflake cannot. When a sender is approved through pairing, the plugin records their ID automatically. Users can also be added or removed by hand:

```
/discord:access allow 184695080709324800
/discord:access remove 184695080709324800
```